Polar Analytics, a plugin that connects a commerce brand's data to Claude, supports multi-store setups, according to its Claude marketplace listing. A multi-store setup is one in which a brand runs more than one store. The same listing adds that the plugin "works with major e-commerce integrations." Both statements come from the listing's own description of the product.